The pull request review crew in anthropics/claude-quickstarts, a group of Claude agents that find and fix bugs in pull requests, was tested by its authors on 98 fresh pull requests from public Python projects. Of those, 58 contained 73 known bugs. Each project's own later tests judged whether the known bugs were fixed, while Claude models graded the other real bugs that weren't on the authors' list. The figures the authors report are means over runs.